**Can a Claude API request carry just a link to a chart?**

Yes, a chart published at a web address can be analyzed without embedding its bytes in the request. Two things can rule this out. An organization admin may have turned off **Allow images and PDFs by URL**, or the platform may be one limited to base64 sources, namely Amazon Bedrock or Claude Models on Google Cloud (Google managed). Otherwise, set the source type of the `image` content block to `url` where `base64` would normally go.